**Where does the `send` call go relative to the `with` block?**

*Code review question on Claude Managed Agents (beta), Python SDK. A teammate nested `events.send` inside the streaming context manager. It looks misplaced to me. Should I ask them to hoist it above?*

Leave it where it is. The pattern opens the session's event stream first, posts the user's message while that stream is open, and then iterates over whatever arrives. That order puts `client.beta.sessions.events.send(...)` within the `with` block, ahead of the `for` loop:

```python
with client.beta.sessions.events.stream(session.id) as stream:
    client.beta.sessions.events.send(
        session.id,
        events=[{"type": "user.message",
                 "content": [{"type": "text", "text": "Write a hello-world script"}]}],
    )
    for event in stream:
        print(event.type)
        if event.type == "session.status_idle":
            break
```

Here `session` is the running agent instance created earlier, and events are the messages exchanged between your application and the agent.